**Q: Steps in the deal-tracker workflow of the investment-banking plugin?**

There are five, and the deal-tracker skill in Anthropic's anthropics/financial-services repository sets them out in this order:

1. Deal Setup, which captures the basic facts of each deal.
2. Milestone Tracking, which follows key milestones per deal.
3. Action Items, which maintains a running list across all deals.
4. Weekly Deal Review, which generates a summary for weekly team meetings.
5. Output, which produces an Excel workbook and, optionally, a Markdown summary.

The first three steps build and maintain the records, the fourth summarizes them for the team, and the fifth packages the result.